**Getting the second page of marketplaces**

After the first call to `GET /v1/organizations/plugin_marketplaces`, a developer might reach for a page number such as 2. Lists in the Plugins API for Claude Enterprise are paged with cursors instead. The first response carries up to `limit` rows along with a cursor string, and the next request sends that exact string as `page`. The field holding the cursor is `next_page`, and its value `null` marks the end. Never decode, edit, or invent the string.